**Removing a Slack channel from Claude Tag with Python**

To delete a Slack channel's settings, sessions, and memory from Claude Tag in a Python script, a Claude Enterprise organization puts its Enterprise Admin API key in the `ANTHROPIC_API_KEY` environment variable and finds the channel's `slch_` ID. That ID goes to the `delete` method under `client.beta.organization.claude_tag.slack_channels`, which calls the beta Claude Tag API. Printing `deleted.slack_channel_id` afterward shows which channel was removed.

```python
import anthropic

client = anthropic.Anthropic()
channel_id = "slch_011CZkZmRt4vNq8sHbYw2KdX"

deleted = client.beta.organization.claude_tag.slack_channels.delete(channel_id)
print(deleted.slack_channel_id)
```